Cold starts take about eight seconds on the serverless function that a board-game rental shop uses to receive Anthropic's alerts. The function does reply `200` eventually, yet some key-failure alerts arrive repeatedly and one went missing during a deploy.

For organization webhooks, in beta on the Claude API, a delivery attempt succeeds only when the endpoint returns a `2xx` status within 5 seconds. Any other response, or none in that time, is a failed attempt. Anthropic retries a failed delivery a few times over the next few minutes, and if every attempt fails it drops the event without telling you. A short outage such as a deploy can therefore lose events.

The shop needs a receiver that answers inside the limit: verify the signature, record the event, return `2xx`, and run slow work afterward. After any outage of the endpoint, it should catch up on missed events.